How long does a federated Claude API token last? The lifetime is configured on the federation rule used in the exchange, and it can be set as low as 60 seconds or as high as 86,400 seconds. A rule that keeps the default uses 3,600 seconds. In Workload Identity Federation, where workloads exchange a signed JWT for a short-lived Anthropic access token, the field that holds this number is `token_lifetime_seconds`.